`outcome_id` is a value that the server assigns to a `user.define_outcome` event in Claude Managed Agents (beta), along with `processed_at`. The event sets an outcome, a goal graded against a rubric. You supply `description`, `rubric` and optionally `max_iterations`. The server then echoes the event back on the session's event stream, and the echoed copy includes both assigned values. The grader's evaluation events, such as `span.outcome_evaluation_start`, also carry `outcome_id` in their payloads.